A platform engineer's AI agent currently only reads project records, and a product manager now wants it to update records, run scripts and send data to outside services. The engineer suspects this changes the review. The second question in Anthropic's four-question agent risk framework, described by Deputy CISO Jason Clinton, addresses it: what actions can the agent take, and on whose behalf? Read-only access is a different concern from read/write. Tool calls, code execution and network egress (traffic leaving for outside destinations) each "widen the aperture," in Clinton's phrase. The second half of the question matters too: every action happens under some identity, and the reviewer needs to know whose. Before approving, the engineer should list each new capability and the identity it would run under.